**A subagent report in Claude Code begins with "[harness: subagent output matched instruction-shaped pattern(s):". What triggers that?**

That is the marker line from the scan Claude Code runs on each subagent's final report before Claude reads it. The line starts with:

```text
[harness: subagent output matched instruction-shaped pattern(s):
```

Two things cause Claude Code to prepend it. One is a report that imitates a tag like `<system-reminder>`. The other is a report that mentions permission settings such as `bypassPermissions` or `--dangerously-skip-permissions`. In the second case the marker line is added, but the mention of the setting stays exactly as the subagent wrote it. The scan doesn't judge whether the content is malicious.